**Q: Cost and time to run the agent security review notebook?**

In `CMA_agent_security_review.ipynb`, the Claude Managed Agents notebook in Anthropic's claude-cookbooks repository that reviews finished agent sessions for actions outside an agent's limits, Parts 1 and 2 run offline in seconds. Part 3 is the only part that calls a model, and it takes about ten minutes. Reading the twenty example sessions costs an estimated $0.09 at list prices on Claude Haiku 5.5, which is the default model, or an estimated $2.79 on Claude Opus 5.5. Both figures are estimates from the `OVERVIEW.md` in `managed_agents/example_data/`.